**Q: What's in company-info.txt in the S&P Global earnings preview skill?**

That file is the company profile that the earnings-preview-single skill, part of the S&P Global plugin in the anthropics/financial-services repository, has Claude write immediately at the end of Phase 1. Its path is `/tmp/earnings-preview/company-info.txt`, and it follows this template:

```
TICKER: [ticker]
COMPANY: [full name]
INDUSTRY: [industry]
MARKET_CAP: [value] (as of [date])
NEXT_EARNINGS_DATE: [date]
NEXT_EARNINGS_QUARTER: [Q# FY#### exactly as returned by API]
BUSINESS_DESCRIPTION: [2-3 sentence summary]
```

Two details matter. The market cap carries its as-of date, and the next earnings quarter is recorded exactly as the API returns it. The business description is kept to two or three sentences.